**Cost and benefit of test-driven development in Claude Code**

The test-driven development workflow in Claude Code has Claude think of test cases and implement the ones you select before it writes code to pass them. It requires more upfront effort. In return, it dramatically increases Claude's effectiveness. It also helps ensure that the resulting code is robust and that it handles edge cases you might not have considered initially.